**I saw a "Verified" label on Automations.app's ads plugin. I'm guessing that refers to Anthropic having confirmed who the developer is. Is that the right reading?**

Yes. Ads Reporting & Optimization - Automations.app carries the Verified developer tier in the Claude marketplace, and the marketplace explains the tier in one sentence: "Verified plugins come from developers whose identity Anthropic has verified." So the label is a statement about the developer's identity. In this case the developer is Automations.app, which makes the plugin and its 18 read-only skills for ads reporting and optimization.